**Q: Beta is on, `display: "updates"` is set, and text does come through from Claude Opus 5.5 on Amazon Bedrock. There's just far less of it than in my quick prototype. Where do I look?**

Compare two things between the prototype and the current workload: the effort level, and how long the chains of tool calls run. Claude Opus 5.5 writes fewer progress updates, its short notes between tool calls, at higher effort. It also writes fewer in long tool-call chains. Either one could account for the drop.

Since text arrives, `display: "updates"` and the `thinking-display-updates-2026-08-18` beta are working. To get more notes, ask for them in the system prompt, or count silent tool-calling steps and send a turn-scoped system message requesting an update.